**Q: I'm in `claude agents` looking at my list of sessions. How do I get into one properly, not just preview it?**

Select the row and press `Enter` or `→`. That attaches you to the background session: the list in Claude Code's agent view gives way to the full interactive conversation, where you can work with Claude directly. You won't have to reconstruct what happened from the transcript, because Claude posts a short recap of the activity since you last looked as soon as you attach.

The preview you're describing is the peek panel, opened with `Space`, which is meant for quick checks and replies. Attaching is the step beyond that. Agent view is a research preview, so these keys may change.